Two prefixes tell apart the values that say where Claude works for a Claude Tag Slack channel: `ccpool_` marks a self-hosted runner pool, while `env_` marks the environment in which Claude's sessions run. Both kinds of identifier share one attribute. When the Anthropic Terraform provider reads channels through `anthropic_beta_claude_tag_slack_channels`, that attribute is `environment_id`, a String inside each item's `settings`.